Claude tells Jonas, a backend developer, that it can't reach a service he mentioned in #payments-api. He has been guessing at what the channel can access by asking Claude to try one system after another.

A list exists. In Claude Tag, Claude in Slack, the channel's Configure page has a **Tools and access** tab. It shows **Connections**, meaning the services Claude can reach from that channel, along with any allowed domains. Jonas opens the page on claude.ai from the **Configure** link in the footer of a Claude reply, or by sending `@Claude !configure`, and checks that tab.

He can view those two lists there but can't change them on the Configure page. A channel's connections are set by an admin, so if the service is missing, the channel likely wasn't granted that access and Jonas should ask an admin about it.